**Q: My client still targets an older MCP revision where this feature was perfectly fine, yet after upgrading the SDK the API is flagged as deprecated. Bug?**

That behavior is intended. Under SEP-2596 (Final, created 2026-04-17), the deprecation marker in a Tier 1 Model Context Protocol SDK (the tier defined in SEP-1730), such as `@Deprecated` in Java or `@deprecated` JSDoc in TypeScript, applies to the SDK's API surface. It is not conditioned on the specification revision a consumer targets. Showing it to people still on an earlier revision is a deliberate forward signal.

The SDK adds the marker in its next release after the revision deprecating the feature is released as Current, referencing the deprecation SEP and earliest removal date where the mechanism permits.